**Posting to a Zoom Team Chat channel as a user: endpoint and payload?**

POST to `https://api.zoom.us/v2/chat/users/me/messages`, with a bearer token in the `Authorization` header. The JSON body needs `message` for the text and `to_channel` for the channel ID. This is the example given by the build-zoom-team-chat-app skill in the Zoom plugin from Anthropic's knowledge-work-plugins repository:

```javascript
await fetch('https://api.zoom.us/v2/chat/users/me/messages', {
  method: 'POST',
  headers: { 'Authorization': `Bearer ${token}` },
  body: JSON.stringify({
    message: 'Hello!',
    to_channel: 'CHANNEL_ID'
  })
});
```

The call belongs to the Team Chat API, which sends messages as a real authenticated user and uses User OAuth. The skill warns that it is not interchangeable with the Chatbot API, which sends as a bot through `/v2/im/chat/messages`.